# Review comments: draft runbook for the Claude Security plugin

The draft under review describes scanning a pull request with the Claude Security plugin in Claude Code:

```text
1. On main, run /claude-security scan my branch to scan the pull request
2. Convert CLAUDE-SECURITY-RESULTS.md by hand for GitHub code scanning
3. Add CLAUDE-SECURITY-* to the repository's .gitignore
4. Package and deploy from the same folder
5. Refresh the README and SECURITY.md some time later
```

**Step 1: must change.** The target has to be checked out from the shell first. For a pull request on `feature-auth`, run `git checkout feature-auth`, then `/claude-security scan my branch`. Please add the single-commit case: `git checkout abc1234`, followed by `/claude-security scan commit abc1234`.

**Step 2: remove.** The scan already writes `CLAUDE-SECURITY-RESULTS.sarif`, a SARIF 2.1.0 log that GitHub code scanning and any other tool supporting that standard can read. Findings are classified by CWE weakness category.

**Step 3: unnecessary.** The `CLAUDE-SECURITY-<timestamp>/` results directory, which is the scan's only change to the checkout, contains a `.gitignore` of its own, so an accidental `git add` won't commit a report. A useful replacement line would explain the opposite case: to keep a report in history for an audit trail, delete that one `.gitignore` and commit the directory.

**Step 4: must change.** Some packaging and deploy tools don't read that `.gitignore`. Move report directories out of the folder for the duration of packaging or deployment.

**Step 5: move to the top.** The scan gives weight to what the README and `SECURITY.md` say about trusted users and intended behavior, so both should be current before scanning begins.